An engineering manager wants his team to learn how to use Claude on Amazon Bedrock. He has started drafting his own test questions so that people can check what they absorbed, and he would like the training to have a clear finish line.

He can skip writing those questions. The Claude Academy course "Claude with Amazon Bedrock" contains eight quizzes. Seven of them close a module: Working with the API, Prompt evaluations, Prompt engineering, Tool use, Retrieval Augmented Generation, Features of Claude and Model Context Protocol. The eighth comes after the Agents module and is the final assessment quiz. The course also has a completion badge. His team members can work through the lessons at academy.claude.com, take each quiz as they reach it, and end with the final assessment.